**Q: A colleague told me the headings that claude-md-improver recommends are optional, and that I can skip any that don't fit my project. True?**

Your colleague is right. The claude-md-improver skill, in the CLAUDE.md Management plugin of Anthropic's claude-plugins-official repository, lists eight recommended sections for a CLAUDE.md file and qualifies the list with "use only what's relevant". The eight are Commands, Architecture, Key Files, Code Style, Environment, Testing, Gotchas and Workflow. A CLAUDE.md file gives Claude Code context about a project, so the choice depends on the project. One that needs no environment variables or setup steps, for example, can leave out Environment.